The raw body goes first and the headers go second when PHP code verifies a webhook from Claude Managed Agents. A handler reads the body from `php://input`, collects the headers with `getallheaders()`, and passes the pair to one call. A typed event comes back after the signature has been checked against `ANTHROPIC_WEBHOOK_SIGNING_KEY`; otherwise a `WebhookException` is thrown. That call is `unwrap()` on the Claude PHP SDK's beta client `$client->beta->webhooks`.

```php
$body = file_get_contents('php://input');
$headers = getallheaders();
$event = $client->beta->webhooks->unwrap($body, $headers);
```